**Capping spending and recording every request**

Nadia, an operations manager, tracks her engineering group's AI spending in a spreadsheet and emails people when they seem to be using too much. She'd rather have hard spending caps, a ceiling on how fast requests go out, and a record of every call to the model.

Her company manages Claude Code in the terminal from the Enterprise Admin Console. For that setup, the way to enforce budgets and rate limits and to log each model request is an LLM gateway. An administrator points Claude Code at it under **Organization settings > Desktop 3P**, on the **Connection** page, where **Inference provider** and its fields send model requests to that gateway.

OpenTelemetry export, which sends metrics and logs to a collector, doesn't replace the gateway here. A developer can stop that export on their own computer or change the identity that it sends.